After twenty years of programming, a senior engineer at a manufacturing firm is irritated that an AI coding assistant keeps missing what he meant by his short requests. He asks a teammate whether there is a quick way to check a prompt before sending it.

Anthropic's guide "How to scale agentic coding across your engineering organization" says that communicating clearly with AI tools takes practice. It observes that many developers expect immediate mind-reading and get frustrated when results miss the mark.

The check it offers is to consider whether a colleague would understand the request. If the answer is no, the developer should anticipate the questions that colleague would have and provide the information upfront. The engineer can reread his draft as though handing it to the teammate beside him, list what she would need to ask, and write those answers into the prompt before sending.